"What are we actually on now, and when does it look at our code?" A new technology director at a publishing house puts the question to her staff, because she needs to describe the company's code-scanning tool accurately in an internal overview.

The company is a Claude Enterprise organization whose projects moved automatically when Anthropic retired the earlier version of Claude Security. As of the Claude changelog entry dated November 23, 2026, the latest version of Claude Security was in public beta, and it scans repositories as code changes. Her overview should therefore state both points: the release stage was public beta on that date, and the latest version's scanning follows changes to the code in the repositories.